Two managers at an event-catering firm are debating which cloud should serve Claude for their menu-costing agents, and the discussion so far has covered only contracts. The developer who built the agents, which use several tools, suspects that a technical question is missing.

She is right. In self-hosted Claude Managed Agents, certain tools and certain agent settings depend on the inference provider, meaning the destination for model calls that `inference.provider` selects: the Claude API, Amazon Bedrock, Claude Models on Google Cloud (Google managed), Microsoft Foundry, or a model gateway that you run. The server's translation of model IDs handles model names, but feature availability is a separate matter.

Her next step is to list the tools and settings that the agents rely on and compare that list with the feature support by inference provider, before anyone commits to a provider.